**Persisting the chosen version ID between CI runs**

A CI job that publishes plugins for a Claude Enterprise organization needs one piece of saved state: the ID of every version it has set as served. Runs that promote no build still send a request naming the version the team wants served, and that ID has to come from somewhere trustworthy. Fetching it from the live plugin is risky, since someone's save in claude.ai might be the version shown there. The Plugins API field to avoid as a source for this value is `served_version_id`.